When a Claude Enterprise member's spend-limit increase request is approved automatically, Anthropic later undoes the raise, and the undoing takes one of two forms: the per-user amount the member had earlier comes back, or the limit is removed and an inherited limit takes over again. The beta Anthropic Terraform provider reports which outcome applies through two read-only variants, `amount` for the first and `inherited` for the second. Both are nested under `auto_raise.reverts_to` on the `anthropic_beta_spend_limit` resource.